`store.postgres_url` is the setting in `gateway.yaml` that points the Claude apps gateway at its Postgres database. The gateway reads `gateway.yaml` at boot, and when no Postgres is configured, boot exits with a config validation error that names this key. Setting `store.postgres_url` resolves the error. For local development, the database can be a throwaway container started with this command:

```
docker run --rm -p 127.0.0.1:5432:5432 -e POSTGRES_HOST_AUTH_METHOD=trust postgres
```